**Can I delete the EFS polling job after launch?**

**Q:** The customer applied directly to Anthropic, got approved and is now live on Enterprise Frontier Safeguards (EFS). I'd like to remove the scheduled status check. And if we ever need to stop EFS for them, how is that done?

**A:** Leave the job running. For a customer who applied directly, keep retrieving the Claude Platform user profile and checking the `storage`, `cmek` and `human_review_exemption` features after onboarding. Use EFS for that customer only while they stay `active`, which means a single successful check at launch isn't enough. To end EFS for the customer, you move their traffic.